**Our monitoring dashboard shows long gaps with no output from a Claude Fable 5.2 agent, yet tools keep firing. Has the model stopped narrating its work?**

It may be narrating into a place your dashboard never reads. Between tool calls, Claude Fable 5.2 reports what it found and what it plans next, and the Claude API returns those notes as progress-update `thinking` blocks rather than `text` blocks. Two things can hide them. A client that renders only `text` blocks skips them, and the default `thinking.display` value, `"omitted"`, leaves their text empty. Set `thinking.display` to `"summarized"`, or to `"updates"` (beta, `thinking-display-updates-2026-08-18` header), and have the dashboard show the `thinking` blocks that contain text.